Running `/start` after memory is already set up does not rebuild what Claude knows about the workplace; in that situation the command simply opens the dashboard. The memory bootstrap, which builds Claude's working and deep memory, runs only when the `CLAUDE.md` file and the `memory/` directory don't exist yet, a condition treated as a fresh setup. Even then it follows the dashboard step. This rule comes from the `start` skill of Anthropic's productivity plugin.